The one-in-ten tolerance governs the spot-check of failures in a Claude Platform eval. A developer reads a handful of outputs that the grader (the scoring function) marked wrong and counts how many look like the grader's own mistakes. Above roughly one in ten, the grader is fixed before any full pass. Skipping the fix means the eval partly measures which variant matches the grader's blind spots.